**Q: Been using hookify a while and have a rule I never want again. How do I get rid of it for good, and can I just edit these files by hand?**

To remove a hookify rule permanently, delete its `.local.md` file. The rules of the hookify plugin, from Anthropic's anthropics/claude-plugins-official repository, are stored as markdown files matching `.claude/hookify.*.local.md`. The plugin's configure command only toggles a rule's `enabled` field, so a disabled rule's file stays in place and the rule can be enabled again later.

Manual editing is also supported: you can open any of those rule files and change it yourself. To see every configured rule, run:

```
/hookify:list
```